Sofia manages a four-person product team and has to justify spending a sprint day on tooling. Her developers currently learn about live bugs late, lose hours in logs and rarely write down what they fixed.

Automated debugging with Claude, a daily GitHub Action that reads CloudWatch logs, attempts fixes and opens a pull request, offers five benefits she can cite:

- **Proactive monitoring:** it catches errors before the team is even aware they exist.
- **Time savings:** it eliminates manual log hunting and debugging sessions.
- **Clear documentation:** each fix comes with detailed explanations.
- **Review process:** pull requests let developers verify fixes before merging.
- **Continuous improvement:** it runs automatically to catch new issues as they arise.

Her estimate should include the setup work: AWS permissions for CloudWatch access, repository write permissions, deduplication logic and limits on the number of errors processed.